Working well with Claude on ticket routing draws on knowledge of how people do the job today. A developer gathers it by asking how the support team prioritizes tickets, how it treats ambiguous tickets and edge cases, and in which cases any existing automated rules or workflows break down. It also helps to learn whether routing picks the support tier or product specialist, and what criteria select the service offering or service level agreement (SLA). This investigation, understanding the current support approach, is the first step and is crucial before automating.